**Follow-up questions that build on an earlier answer**

A question about flaky tests in "the recent failures" names no repository, so it depends on an earlier turn in which the repository's CI status was requested. The observability agent in the Claude Cookbook (notebook published September 12, 2025, written in Python with `claude_agent_sdk`) links the two turns with one keyword argument on the cookbook's `send_query` helper. That argument is `continue_conversation`, passed as `True` on the later call.

```python
from observability_agent.agent import send_query

await send_query("What's the current CI status for facebook/react?")
await send_query(
    "Are there any flaky tests in the recent failures? You can only make one tool call.",
    continue_conversation=True,
)
```